A ticketing startup uses Claude to answer attendee questions, and it has just signed a large music festival. The developer's forecast shows festival weekend traffic above what the organization may send to the Claude API each minute. His fallback idea is to turn the assistant off for half of the attendees.

Before cutting the feature, he can ask for more. An organization can request higher Claude API limits, and the Claude documentation describes the process under "Requesting higher limits." The API enforces two kinds of limits, both tied to the organization's usage tier: rate limits on requests and tokens per minute, and spend limits on monthly cost.

To know what he is short of, he compares his forecast with the current values at `https://platform.claude.com/spending/rate-limits` and `https://platform.claude.com/spending/spend-limits` in the Claude Console, then follows the documented process.